Filtering results with code had, by Anthropic's account, already proved effective in other agentic workflows before it was applied to web search. To give the technique native support on its API, the company had added tools including code execution and programmatic tool calling. On February 17, 2026, Anthropic carried the same techniques over to its web search and web fetch tools, where the feature is known as dynamic filtering.